**Finding the button**

Wen, a technical writer, wants Claude to check each week for documentation that has gone stale, even with her laptop closed. She has the Desktop app open and can't see where to begin.

She needs a Claude Code cloud scheduled task (research preview; Pro, Max, Ultra, Team, and Enterprise plans). There are two ways in:

- **Browser:** go to claude.ai/code/routines.
- **Desktop app:** in the **Code** tab, click **Scheduled**, found in the sidebar, in its **More** menu, or in the tabs in **Your library**.

Next she clicks **New task** or **New** to open the **New scheduled task** dialog. If the Desktop app shows a menu with **Local** and **Cloud**, she selects **Cloud**. If a menu containing **Set up manually** opens, selecting **Set up manually** brings up the dialog. A full-page form sometimes opens in place of the dialog.